**Getting a private answer about a public Slack channel**

If you want a summary of a public channel that only you can see, message Claude directly and mention the channel, for example `summarize the last week of #product-feedback`. Privacy of the answer is the whole benefit, because Claude Tag's Slack search reaches the same public channels in the workspace whether the request comes from a channel or a DM. Moving to a DM also helps when your current channel has guests, since workspace search doesn't work there; a guest-free channel is the other option.